A wedding-planning service lets couples hand a seating chart to a Claude agent. One couple supplies last month's outdated chart, and the developer wants to pull it out of the running conversation without deleting the session.

In Claude Managed Agents the chart is a session resource, a file attached to the session, and a resource can be detached. The Anthropic Java SDK does this on its beta client:

```java
import com.anthropic.models.beta.sessions.resources.ResourceDeleteParams;

client.beta().sessions().resources().delete(resource.id(), ResourceDeleteParams.builder()
    .sessionId(session.id())
    .build());
```

Argument placement matters here. The resource ID goes first, and the session ID is set inside `ResourceDeleteParams`, which belongs to `com.anthropic.models.beta.sessions.resources`. That differs from `resources().add(...)`, whose first argument is the session ID. The `resource` object above is the one that `add` returned when the chart was attached.